**Q: Suppose I open a repo I don't trust with Claude Code in VS Code. Could settings checked into it switch off my hooks or enable a plugin?**

Not from version 2.1.323 on. That Claude Code release (November 12, 2026) changed VS Code sessions in an untrusted folder so that the repository's settings can no longer disable your hooks or turn plugins on or off. The same change applied to self-hosted runners operating under `--trust-workspace false`. Those are the two environments it named: an untrusted folder in VS Code, and a self-hosted runner with that flag set to `false`.